Kwame, a solo practitioner, filled in his profile some time ago, and his answers were saved in an older location. He would rather not answer everything again.

The legal-builder-hub cold-start interview, in Anthropic's claude-for-legal repository, covers this in its first step. It has Claude look at two places:

```
old cache path: ~/.claude/plugins/cache/claude-for-legal/legal-builder-hub/*/CLAUDE.md
config path:    ~/.claude/plugins/config/claude-for-legal/legal-builder-hub/CLAUDE.md
```

When a populated CLAUDE.md sits at the old cache path and none exists at the config path, Claude is told to copy it to the config path and tell the user what was migrated. Populated means that the file has no `[PLACEHOLDER]` markers left in it. If Kwame's old file is complete and the config path is empty, running `/legal-builder-hub:cold-start-interview` carries it forward and reports what moved.